A regional library system wants Claude to assist staff with routine work, but the developer in charge has no process beyond "write instructions when someone asks." She wants a path from idea to retirement.

Agent Skills, which are instruction folders built around a `SKILL.md` file, have a six-stage enterprise lifecycle:

1. Plan
2. Create and review
3. Test
4. Deploy
5. Monitor
6. Iterate or deprecate

She is at stage one. Planning looks for workflows that are repetitive, are error-prone, or need specialized knowledge. It then maps those workflows to organizational roles and determines which are candidates for Skills.

At the library, weekly overdue summaries are repetitive, interlibrary loan forms are error-prone, and cataloging rare maps needs expertise. She ties each to a role, such as circulation clerk or cataloger, and decides which go forward to creation and review.